**I keep mixing up `page`, `next_page` and `prev_page` on Claude API lists. Which do I send and which do I read?**

In the Claude API's `page` cursor scheme, three names go in the URL as query parameters and two come back in the response.

You send `limit` (the most items per page), `page` (an opaque cursor copied from an earlier response) and `order` (`asc` or `desc`, where sorting is supported).

You read `next_page` and `prev_page`. A `null` in `next_page` means there are no further results. A `null` in `prev_page` means you are on the first page. Only one endpoint returns `prev_page`: `GET /v1/sessions`, part of the beta Sessions API for Claude Managed Agents. Either cursor is used the same way, by passing its value as `page`.